**Q: I've spent years learning what AI systems can do, but I'm new to the field I now work in. Is my AI knowledge enough to delegate well?**

Not by itself, according to the AI Fluency framework taught on Claude Academy. Delegation, which means deciding what you do, what AI does and what you do together, calls for two kinds of knowledge: domain expertise, meaning expertise in your own field, and an understanding of AI capabilities. You have the second and are still building the first. The requirement runs the other way too, so a veteran of the field who doesn't understand AI capabilities is also missing a piece. The framework treats effective Delegation as essential for working effectively and efficiently with AI systems.